Kofi writes Ruby jobs for a translation agency whose pipeline stores its records as JSONL, a format with one JSON value on each line. He is evaluating libraries for calling Claude and wants to know whether he must write his own line-by-line handling, his own upload code, and special cases for payloads that are not plain hashes.

The Anthropic Ruby SDK (anthropic-sdk-ruby) covered these points in version 0.1.0-alpha.1, released on 2025-04-08. That alpha release added JSONL support, support for JSONL uploads, and support for streaming uploads. It also allowed all valid `JSON` types to be encoded.

Kofi can plan on the SDK for JSONL handling and uploads. One neighbouring change matters for older upload code: the same release began encoding objects in multipart encoding as JSON, which was listed as a breaking change.